**Help, `input_tokens` collapsed after I enabled prompt caching on the Claude API. Is my long document getting cut off?**

A drop like that is expected with caching, because `input_tokens` counts only the uncached tokens, which are billed at full cost. The Claude API reports the rest of your input in two other `usage` fields. `cache_creation_input_tokens` counts tokens written to the prompt cache, at roughly 1.25x cost. `cache_read_input_tokens` counts tokens served from the cache, at a reduced price that differs by model. Print all three from the Python response and look for your document's tokens in the cache fields:

```python
print(response.usage.input_tokens)                 # uncached
print(response.usage.cache_creation_input_tokens)  # written to cache
print(response.usage.cache_read_input_tokens)      # served from cache
```